Context size does not separate the current Claude models, since all offer a 1M window and 128K max output. Price and defaults do, apart from which Claude Opus 5.6 also belongs to the lineup. Starting from $0.10 / $0.50 per million input / output tokens, with adaptive thinking, `medium` default effort, and a Jun 2026 cutoff, is Claude Haiku 5.5. At $2 / $10, with adaptive thinking always on, `medium`, and Oct 2026, is Claude Sonnet 5.6. At $8 / $40, also always on, with `high` and Jun 2026, is Claude Fable 5.2.